# How to create and mark a user profile in one request on Claude Platform

A platform that serves Claude to end customers can mark a customer's user profile as eligible for Enterprise Frontier Safeguards (EFS). Creation and marking can share a single call, which uses a beta.

1. **Confirm eligibility.** If Anthropic approved your eligibility criteria in writing, test the customer against them first, and write down the criteria, the date, and the outcome. A pass, combined with a direct agreement between you and the customer, lets you mark them without Anthropic's eligibility list. After a fail, look for them on that list too.
2. **Add the beta.** Include `platform-efs-attestation-2026-11-05` in the user profile create request. In the SDK and the CLI, call the beta create method and pass this beta to it.
3. **Add the attestations.** The field name depends on the SDK language:

| Where | Name |
| --- | --- |
| Default | `policy_attestations` |
| Java, PHP | `policyAttestations` |
| C#, Go | `PolicyAttestations` |

4. **Skip the verification link.** Your mark stands in for Anthropic's own verification, so on Claude Platform you don't generate or send this customer an EFS verification link. You can also leave unused any Verification Portal (portal.anthropic.com) link that the Claude Console shows when you add or mark a profile.

Steps 2 and 3 are identical when the customer is getting zero data retention (ZDR) instead of EFS, because the two programs use one mark. ZDR still has terms and a workspace of its own, which need their own setup. The shared mark is also why a ZDR customer's status appears in `programs.efs.status` (`Programs.Efs.Status` in C# and Go).